**What is the Enrichley plugin I saw on the Claude marketplace, and what does it do?**

Enrichley is a plugin listed on the Claude marketplace for B2B lead work, meaning prospecting among businesses. Inside Claude it finds, enriches and validates leads through four features. Company Lookalike finds companies similar to an existing customer. People Search finds decision-makers at companies. Email Finder finds and verifies their work emails. Email Validation checks email addresses that you already have. Enrichley describes the result as a lead-generation workspace built around your best customers. Using the plugin requires an Enrichley account with an active subscription.